**Patlytics non-patent literature: where does it come from?**

From OpenAlex. The Patlytics connector for Claude includes a non-patent literature search, and that search runs via OpenAlex. Non-patent literature here means the scientific literature, as opposed to patent documents. This search is one of the connector's five read-only tools, alongside semantic patent search, patent lookup, and listings of the organization's Workspace patents and the user's Patent Vault. A user researching an invention through Patlytics can therefore check scientific publications as well as patents.